**Q: My manager wants one sentence on what parallel reading buys us versus what a review step buys us in Claude Managed Agents. Help?**

Try this one: "Reading items in parallel and combining the findings gives us speed and coverage, while reviewing every item is what raises quality."

Some context for follow-up questions: both happen inside a dynamic workflow run, a Managed Agents (beta) feature in which the agent writes a workflow that puts many agents on a task. Fanning out gets through all the items sooner. For better results on each item, the system prompt asks a second agent to review every one and look for what the first missed. That costs roughly one extra agent per item, so a 200-item job adds about 200 agents, each using tokens. Skip it when cheap or fast is the goal.